**Q: Sending DELETE to a HubSpot CRM record wipes it for good, doesn't it?**

No. `DELETE /crm/v3/objects/{type}/{id}` only archives the record. The hubspot-api skill's endpoint reference in Anthropic's claude-tag-plugins repository describes it as a soft delete, with the record kept about 90 days in the recycle bin. Permanent removal is a different endpoint, `POST /crm/v3/objects/{type}/gdpr-delete`, which performs a GDPR delete and takes the body `{objectId}` or `{idProperty, objectId}`. That call is irreversible, so the two endpoints should not be treated as interchangeable.

```
DELETE /crm/v3/objects/{type}/{id}          archive (soft delete)
POST   /crm/v3/objects/{type}/gdpr-delete   permanent, irreversible
```